After attaching a Google Cloud KMS key to a workspace, the operator of a translation service for board-game rulebooks wants to see from her own side that Anthropic is using it. The Claude Console said **Workspace settings updated.**, but she would like a record in Google Cloud.

With a customer-managed encryption key (CMEK) on Claude Platform, meaning a key in her cloud account that protects the workspace's data, that record is the cloud provider's audit log. Once the key takes effect, the log shows Anthropic's calls to the key.

On Google Cloud this depends on a setting that is off by default. Cloud KMS Data Access audit logs, both Data Read and Data Write, have to be on for Cloud Logging to record Anthropic's use of the key. If the log stays empty, she should check those two settings.